**Q: My understanding is that with zero data retention on Claude Code, an organization's smart reports still work but leave Claude Code out. Have I got that right?**

That's right. If an organization has zero data retention for Claude Code, its Claude Enterprise smart reports can cover chat and Cowork, but they can't cover Claude Code. Smart reports show what a team gets done with Claude and what it costs, based on a sample of the team's transcripts that Claude groups into workstreams. This restriction differs from the one for customer-managed encryption keys, a HIPAA configuration, or a hybrid deployment, where Anthropic says smart reports aren't currently available.